**Stopping pairing-code replies to strangers on a Claude Code Telegram bot**

Strangers who message a bot run by the Claude Code Telegram plugin can receive pairing codes in reply while the plugin remains on its default policy, `pairing`, which exists for capturing IDs. After pairing succeeds, the plugin's README advises locking the bot down by switching policies. Claude can do this on request, or the user can set `allowlist` with this command:

```
/telegram:access policy allowlist
```